**My understanding is that the Intuition Pumps document scores biological and technical assumptions separately. Is that correct, and what do "fixed" and "floating" mean on the same page?**

That's correct. In the Problem Ideation Document that Claude produces with the Intuition Pumps skill, part of Anthropic's bio-research plugin, biological assumptions and technical assumptions are listed separately. Each carries a risk level from 1 to 5. They appear under the heading Key Assumptions & Risk Assessment on Page 2, the Critical Analysis.

The other two terms describe the project's parameters. Fixed parameters are the things that must stay constant in the project. Floating parameters are the things that can adapt, for instance if obstacles arise.